Realistic footage, such as lifelike people on screen, is outside what Claude's animation feature makes. The reason is that no video generation model is involved: Claude builds each animation as code that animates text, charts, shapes, and images. A user on a Team or Enterprise plan who tries Claude Motion, which is in beta, should expect animated content of that kind and not camera-style video.